`requests_per_minute` and `input_tokens_per_minute_cache_aware` are examples of limiter types for an Anthropic workspace's rate limits. When Terraform reads those limits, the limiter type appears in a String attribute called `type`. Three more read-only attributes accompany it: `value`, `org_limit` and `source`. Together the four form one element of `items.limits` in the Anthropic provider's `anthropic_workspace_rate_limits` data source.